**The condition on `defer_loading: true`**

`defer_loading: true` exempts a tool from the prefix check only while nothing has referred to that tool. The check, run by the Claude API for models with preserved thinking such as Claude Mythos 5.1, compares `system`, `tools`, and earlier messages with what each thinking block recorded, and a change makes later thinking invalid. A deferred tool isn't in Claude's context until something refers to it, which is why an unreferenced one doesn't count.